A bakery chain keeps all its AWS resources in one region near its stores, including the Amazon S3 bucket connected to the Claude Platform workspace for its production-planning assistant. The developer wants to confirm who assumes the IAM roles that setup created, and his habit is to search logs in the chain's home region.

For a bucket used with Enterprise Frontier Safeguards (EFS, in beta), the place to look is AWS CloudTrail **Event history** in `us-east-2`, wherever the bucket itself lives.

He switches to `us-east-2` and reads the `AssumeRole` calls into those roles. Each should come from the Anthropic AWS account that his setup file named. Setup files from the Claude Console name account `804820989669`. A call from anyone else goes to his Anthropic account team. Logging object reads, writes, and deletes is an additional step.